A junior engineer named Kofi has just joined a team that adds shared browsing to client websites. His lead points him to a folder of Markdown files, and he wants to know how it is laid out before reading.

The folder is `cobrowse-sdk/`, the documentation directory of the zoom-cobrowse-sdk skill in the partner-built Zoom plugin (anthropics/knowledge-work-plugins on GitHub), which covers the Zoom Cobrowse SDK. `SKILL.md` is the entry point and `get-started.md` is the step-by-step setup guide. Four folders hold the rest:

- `concepts/`: two roles pattern, session lifecycle, JWT authentication and distribution methods
- `examples/`: working examples, such as customer and agent integration
- `references/`: API, settings, event and error references, plus crawled official Zoom docs
- `troubleshooting/`: common issues, error codes, CORS and CSP, and browser compatibility

Kofi begins with `SKILL.md`. He notes that an `error-codes.md` file appears in both `references/` and `troubleshooting/`.